**I replayed my Claude message thread after `thread_not_found`, the create call went through, and the very next continue failed the same way. Keep retrying?**

Stop using a thread for that conversation. With message threads (beta, Messages API), a replay is a new create request carrying the full conversation. When the continue request right after a replay returns `thread_not_found` again, the API may be unable to store that conversation. A very large conversation is one example.

A successful create response doesn't prove otherwise, since no response reports whether the turn was stored. Send the conversation as an ordinary `POST /v1/messages` request with the `thread` field left out, including the full `messages`, `system` and `tools`. Build this fallback into your error handling so that it doesn't loop between replay and failure.